Sometimes a remote MCP server is meant to receive a credential that Claude Code protects, for example the value held in `NPM_TOKEN` or `ANTHROPIC_API_KEY`. Referencing the original variable in the server's `url` or `headers` yields an empty value, and a `:-default` fallback on it is ignored. The way through is a second environment variable: give it a name of your own, put a copy of the credential in it, and write `${...}` around that new name in the server's configuration in place of the protected one.